To switch off a credential so that the Anthropic SDK falls through to Workload Identity Federation, delete the environment variable; do not blank it. Assigning nothing, as in `ANTHROPIC_AUTH_TOKEN=""`, is unreliable, because the SDK can still give that empty value its place in credential precedence, and authentication then fails on an empty credential. The dependable form is `unset VAR`, for example `unset ANTHROPIC_AUTH_TOKEN`.